Seven skills and a connector to api.paperform.app make up what is included in Paperform's plugin on the Claude marketplace. Three of the skills produce forms: build-a-form, document-to-form and event-registration-with-payment. One, build-a-workflow, handles automation. Another, send-for-signature, handles e-signatures, while summarise-responses reports on submissions. The remaining skill, client-onboarding, combines an intake form, a workflow and an agreement in one flow.